One codebase powers a property-maintenance chatbot that routes easy requests and hard ones to different Claude models. The developer wants to drop in the occasional note, such as "ask for the unit number", and wonders whether a system message in the middle of the conversation works everywhere.

It doesn't. Mid-conversation system messages are accepted only on certain platforms and by certain Claude models. On the platforms that accept them, every model with preserved thinking is covered, a group that includes Claude Opus 5.6, Claude Sonnet 5.6 and Claude Haiku 5.5. Preserved thinking is the feature under which changing earlier messages can invalidate Claude's thinking.

The router therefore needs two paths. Where the platform and model accept system messages, send the note as a `role: "system"` message after the newest user message. For a model that takes no system messages, put the reminder in a text block in the user message.